A hobbyist programmer who pays his cloud bills out of his own pocket has edited some code in the Anthropic Terraform provider. He wants to check that nothing broke, but he worries that the checks might create real things in his account and cost him money.

The default test command in anthropics/terraform-provider-anthropic leaves out the tests he is worried about:

```sh
$ scripts/test
```

This executes the schema and unit tests. It does not run the acceptance tests by default. Those are the tests that interact with real resources in the cloud, and they are left out because they could incur fees. Running them takes a deliberate step, setting the `TF_ACC` environment variable, so he leaves that variable unset and runs the plain script.